**Can I pull a specific earlier version of a Managed Agent? I assumed the Claude API only ever returns the latest one, and I tried thinking of version 0 as the original.**

You can ask for a specific one. The beta Get Agent endpoint (`GET /v1/agents/{agent_id}`) takes an optional query parameter named `version`, a number in int32 format. The most recent version is what you get when you leave the parameter out. Zero is not allowed, because any value you supply must be at least 1.

```bash
curl "https://api.anthropic.com/v1/agents/$AGENT_ID?version=1" \
    -H 'anthropic-version: 2026-10-21' \
    -H 'anthropic-beta: managed-agents-2026-04-01' \
    -H "Authorization: Bearer $ANTHROPIC_API_KEY"
```

This query parameter selects the agent's version and is separate from the `anthropic-version` header.